**CPU autoscaling doesn't add gateway replicas even though requests are queuing**

*I figured CPU-based autoscaling would handle any overload on our Claude apps gateway. But developers are waiting and no new replicas appear. Why not?*

A replica that has reached its concurrent upstream request limit (256 by default) puts further requests in a queue, and that queuing doesn't trigger a scale-out on a CPU-based autoscaler.

The fix is to choose the target from observed behavior. Find the moments when your replicas log the warning containing `client requests are open`, which appears while a replica has more open requests than its limit, and note their CPU level then. Set the autoscaler's CPU target below that level, so that scale-out begins before replicas reach the point where they queue.